**One of our chaos experiments in Steadybit failed overnight. What can Claude actually dig into afterward through the connector?**

With the Steadybit connector, Claude can review a past execution, meaning a run of an experiment, step by step. It can read the execution logs and query the metrics that were recorded during the run. Beyond the single run, it can pull reliability advice and service risk reports from Steadybit. You can also ask directly why the experiment failed. According to the connector's Claude marketplace listing, the answer is "an analysis grounded in the actual run data, not guesswork."